**Decision guide: when to reach for the process-doc skill**

The process-doc skill in Anthropic's Operations plugin, run as `/process-doc`, writes a standard operating procedure (SOP). Its description names four situations that it is meant for, and the questions below match a need to each one.

*Does the process live in someone's head?* Formalizing such a process is the first listed use.

*Is it unclear who owns what?* The skill is meant for building a RACI, a matrix whose letters stand for Responsible, Accountable, Consulted and Informed. In the skill's template, each process step forms a row, and the four columns record who does it, who owns it, who to ask and who to tell.

*Is a handoff or an audit coming?* Writing an SOP for either occasion is the third listed use.

*Does real practice differ from the standard path?* The fourth use is capturing the exceptions and edge cases of how work actually gets done. The template holds these in a two-column table, Scenario and What to Do, so that each exception sits beside its handling. The next section, Metrics, is also a table, with the columns Metric, Target and How to Measure.

One further question affects what happens to older material. *Might the process already be written up somewhere?* If a knowledge base connector is connected (the skill refers to it by the placeholder `~~knowledge base`), the skill tells Claude to search for existing process documentation so that it can be updated rather than duplicated. Under the same condition, the skill tells Claude to publish the completed SOP to the user's wiki.